# Architecture decision record: HTTP retry layer for our Compliance API client

**Status:** accepted

**Context.** Our service calls Claude Platform's Compliance API through a generic HTTP library whose default policy resends on any 5xx. That default is unsafe here. When a 500 is deterministic, the API adds the response header `x-should-retry: false`, and every further attempt fails in the same way.

**Options.**

- *Use the Anthropic SDK.* It obeys `x-should-retry` automatically.
- *Keep the generic library.* We must then suppress retries ourselves whenever `x-should-retry` is `false`.

**Decision.** We keep the library and replace its default with these rules.

1. A 500 with `x-should-retry: false` is never resent.
2. A 500 without that header is transient. It gets exponential backoff, beginning at 1 second and doubling to at most 60 seconds.
3. Statuses 502, 503, 504 and 529 get the same backoff.
4. Four groups of 503 are excluded from rule 3 and routed to their own handlers:
   - a small set from the local session endpoints (sessions run on users' machines) that depend on an organization's settings or encryption key rather than on load;
   - `error.details.error_code` of `deletion_not_run` together with `x-should-retry: false`;
   - the code `organization_data_location_unknown`;
   - any 503 from the Security posture endpoint, which can keep recurring for one organization.
5. For project and file deletes in the new projects experience, a 503 with no error code leaves the outcome unknown: the delete might have run partly or completely. We retry it as we would after a timeout.

**Consequences.** The retry hook needs the status, the headers, the parsed body and the identity of the endpoint. A policy keyed on status alone cannot express rules 1, 4 or 5. Our records must not mark a delete as "not performed" on the basis of a 503 without a code.